An organization owner who creates an Enterprise Admin API key for their own Claude Enterprise organization has a short list of permissions, called scopes, to pick from. Three of them read data and one deletes it, and all belong to the Compliance API. By name, they are `read:compliance_activities`, `read:compliance_user_data`, `read:compliance_org_data`, and `delete:compliance_user_data`. Selecting them isn't sufficient by itself, because the Compliance API has to be on before any of the four works.